**Q: Someone told me TELUS and Anthropic both took part in a G7-related AI reporting scheme. True?**

That is accurate. Anthropic's TELUS customer story states that both companies were among the first in the world to submit to the Hiroshima AI Process (HAIP) Reporting Framework. The story places the submissions earlier in the year in which it was written.

Through the framework, TELUS and Anthropic shared proven approaches and best practices for safe and trustworthy AI development, in alignment with the G7 AI Code of Conduct. The story offers this in explaining why TELUS partners with Anthropic: it says both organizations understand that success can only be achieved by embedding responsibility into data architecture, governance and workflows.